A franchise business has dozens of Slack workspaces, yet Marek's nightly export of Claude Tag workspaces always stops at 20 rows.

Twenty is the default page size of the Claude API's beta List Slack Workspaces endpoint. The `limit` parameter accepts 1 to 100 items per page. To continue, Marek copies the response's `next_page` value, an opaque cursor, into the `page` parameter and repeats until `next_page` is null, which marks the last page.

```bash
curl "https://api.anthropic.com/v1/organizations/claude_tag/slack_workspaces?limit=100&include_inherited=true&page=$NEXT_PAGE" \
    -H 'anthropic-version: 2026-10-21' \
    -H 'anthropic-beta: experimental-claude-tag-2026-10-21' \
    -H "Authorization: Bearer $ANTHROPIC_API_KEY"
```

A cursor resumes only a request with the same `include_inherited` value, the switch between applied and stored settings. If his first request sent `include_inherited=true`, every follow-up must send it too.